An operations manager, Yusuf, is putting together a short briefing for a customer support team that has begun using AI to draft replies. His notes currently say only "the AI can be wrong." He wants something more specific, so that the team has names for the problems they discuss.

The Claude Academy tutorial "Can you trust what AI tells you?" gives him that vocabulary. The 5-minute video names two ways that AI answers go wrong. One is hallucination, and the other is sycophancy. Yusuf can replace his vague line with those two terms and send the team to https://academy.claude.com/tutorials/can-you-trust-what-ai-tells-you, where the video presents both. The same tutorial also shows viewers how to set their own level of scrutiny for the answers that an AI gives them.